**Q: What shape does the report take when the Engineering plugin's code-review skill finishes?**

The code-review skill in Anthropic's Engineering plugin (anthropics/knowledge-work-plugins) uses a markdown template headed "Code Review: [PR title or file]", followed by five sections:

```markdown
## Code Review: [PR title or file]

### Summary
### Critical Issues
### Suggestions
### What Looks Good
### Verdict
```

Summary is a 1-2 sentence overview of the changes and overall quality. Critical Issues is a numbered table with columns for file, line, issue and severity. Suggestions is a numbered table with columns for file, line, suggestion and category. What Looks Good lists positive observations, and Verdict closes the report with Approve, Request Changes or Needs Discussion.